`async_tools` is the name of the session field for async tools in Claude Managed Agents (beta, header `managed-agents-2026-04-01`), but four SDK languages spell it differently:

| SDK | Field name |
| --- | --- |
| Java, PHP | `asyncTools` |
| C#, Go | `AsyncTools` |

Outside those four SDKs, the name keeps its underscore form.